The Client ID is not the only possible basis for deciding which Okta workloads an Anthropic federation rule matches. In Workload Identity Federation for the Claude API, a rule can test other token content through its `claims` map or through a Common Expression Language (CEL) `condition`. That content is placed in the access token as a custom claim, defined on the Okta authorization server under its **Claims** tab.